**Q: Writing a results parser for Claude Message Batches. What does an entry look like if it was wrongly flagged as customer-paid?**

Expect the result `errored`, with the error type `invalid_request_error`. Message Batches can't bill a customer under Linked billing, the beta feature through which a customer's own Claude organization pays for usage in your app. Any request in a batch that's marked for the customer to pay is refused, and the refusal appears in that request's result.

To recover such an entry, resubmit it as one that your organization pays for, either with `bill_to` set to `self` or with no `billing_policy` field. Nobody was billed for the refused attempt.